The token and context limit check for a Claude eval confirms that no case gets clipped. It compares the longest prompt and the longest plausible correct answer against the configured context window and `max_tokens`. Truncation is easy to misread as the model choosing to stop, so a clipped response must surface as `status: truncated` and not as a wrong answer.